A choir director wants small icons beside each singer's name showing who is muted, whose camera is on and who joined audio by phone. The data is in the `Participant` interface of the Zoom Video SDK for Web, described in the API reference of the partner-built Zoom plugin for Claude. Each participant has a numeric `userId` and a `displayName`. The `audio` field gives the audio type and is `''`, `'computer'` or `'phone'`. Five booleans report state: `bVideoOn` (video on), `muted` (audio muted), `sharerOn` (sharing screen), `bShareAudioOn` (sharing audio) and `isHost`. The client's `getAllUser()` returns these objects as an array.

```typescript
for (const p of client.getAllUser()) {
  console.log(p.displayName, p.muted, p.bVideoOn, p.audio === 'phone');
}
```